**What decides which workspace owns a new tunnel**

The current selection in the Claude Console's sidebar workspace picker determines where a new tunnel lives. If a staging workspace is selected when you click **New tunnel** and create it, the tunnel belongs to staging, so check the picker beforehand. The reason is that MCP tunnels, a research preview feature on Claude Platform for reaching MCP servers in a private network, are scoped to a workspace.